At a small animation studio, teammates are asked to type their initials into the first message of every storyboard-agent run so that the developer can later tell whose run is whose. Half of them forget.

The convention can be retired, because the Claude Console already records this for Claude Managed Agents (beta). On the Sessions page at `platform.claude.com/sessions`, the **Created by** column shows who started each session. The list covers every session in the workspace and also shows status, agent, token usage, cost and creation time, so a run and its creator appear in the same row.

Selecting a session opens the session viewer, with its timeline minimap, transcript and Inspector panel. The viewer is accessible only to Developers and Admins.